`modernize-transform`, the module-rewrite command of Anthropic's Code Modernization plugin, can fill in its own module or target stack when either argument is empty. It tells Claude to read `analysis/$system/MODERNIZATION_BRIEF.md` and take the target stack named there. For the module, Claude finds the earliest phase whose `Command:` is `transform` and picks its first module that has no `modernized/$system/<module>/TRANSFORMATION_NOTES.md` yet. Without a brief, the target comes from `INTENT.md`. Claude is told to say which it picked.